A nightly job at a wholesale bakery has an agent reconcile ingredient orders. When a run goes wrong, the log shows nothing useful, because the developer's loop looks only for the agent's replies and for the point where it stops.

A Claude Managed Agents session (beta) reports errors through the `session.error` event on its event stream, so the loop needs a case for that type. In the Python SDK the text is at `event.error.message`, and a conditional guards against a missing `error`:

```python
with client.beta.sessions.events.stream(session.id) as stream:
    for event in stream:
        match event.type:
            case "session.error":
                error_message = event.error.message if event.error else "unknown"
                print(f"\n[Error: {error_message}]")
                break
            case "session.status_idle":
                break
```

If `event.error` is absent, the job logs "unknown" and leaves the loop. The stream should be opened before the job sends its request.